**Python has a class for the spend-limit error. What's the equivalent in Go and Rust?**

Neither language uses a class here. Both Claude API SDKs have you compare the error code, the value in `error.details.error_code` that names one specific cause of an error.

In Go, every error code has its own constant:

```go
var apierr *anthropic.Error
if errors.As(err, &apierr) &&
	apierr.ErrorCode() == anthropic.ErrorCodeEnforcedSpendLimitReached {
	// monthly spend cap reached
}
```

In Rust, the test is a match guard, and `ErrorCode` lives in `anthropic::error`:

```rust
CallError::Api(error)
    if error.error_code() == Some(&ErrorCode::EnforcedSpendLimitReached) => { /* spend cap */ }
```

Place that Rust arm above broader ones, as the first match wins. The Messages API sends this code with a spend-cap 429, but other APIs such as Claude Managed Agents don't.